# Design note: seat capacity for JIT or SCIM provisioning on Claude Enterprise

**Scope.** This note covers Claude Enterprise organizations on the single Enterprise seat model that add users through JIT or SCIM provisioning.

**Default behavior.** A user who is provisioned through either method is given an Enterprise seat automatically at the moment they are added. The assignment has one condition: the organization's seat allocation must have a seat available.

**Failure mode.** When the allocation is full, provisioning does not complete. It remains that way until an owner purchases an additional seat, so an onboarding plan depends on an owner being ready to buy seats when new users outnumber free ones. Seats can be added at any time during the annual term under **Organization settings > Organization and access**, with a prorated charge billed immediately.

**Counting capacity.** Any estimate of headroom must include pending invitations, since they count toward the seat limit even before they are accepted. The visible sign of this is an "Add member" action that is unavailable although seats show as available. Revoking invitations that will never be accepted, or buying more seats, resolves it.

**Manual overrides.** Automatic assignment is not final. Once a user has been provisioned, Admins and above can adjust that member's status in **Organization settings > Members**, for example by removing the seat assignment.

**Division of duties.**

- Admins and above adjust the status of provisioned members.
- Owners and Primary Owners, or members with a custom role that has Billing set to "Can manage," purchase seats.